**Q: Claude Security results in our own tooling: how?**

Through an API. Anthropic's October 21, 2026 changelog entry for the Claude Security beta says that findings, the issues its scans report, reach a team's tools through an API. There is a second way to connect as well: Claude Security is available as an MCP connector, where MCP is the Model Context Protocol, in two places, claude.ai and Claude Code. The API carries findings out to the tools your team uses, and the connector makes Claude Security available from within claude.ai and Claude Code. Both were announced as part of the version released in public beta for Claude Enterprise customers.